To see clippy warnings, a Claude Code user can ask Claude to "check for clippy warnings in my project". For navigation, the suggested requests are "go to the definition of this struct" and "find all references to this function", and for analysis it is "analyze this Rust code". These example prompts come from the listing for the Rust Analyzer LSP plugin and apply after it has been installed.